**Which classifier definition Claude Approvals runs**

A custom classifier's definition lives in `.claude/classifiers/<name>/`, in `def.yml` and, for a long question, `prompt.md`. Claude Approvals runs the default branch's copy of the definition and prompt. The copy inside a pull request doesn't run, even when that pull request edits it. The files in the classifier's folder are protected files. Claude Approvals is in public beta for organizations on Team and Enterprise plans.